Turning separate planning documents into a finished research project plan takes four steps in order: collect what the earlier skills produced, shape a narrative arc, prepare the formats for communicating the project, and write an integration document. These steps are numbered Phase 1 through Phase 4, and together they make up the workflow of Skill 8, Integration and Synthesis, in the scientific-problem-selection skill of the Bio-Research plugin.